`evaluated_permission` permits execution of a Claude Managed Agents (beta) custom tool call in just two situations. One is the value `allow`. The other is the value `ask`, provided your application has already approved that call with a `user.tool_confirmation` event whose `result` is `"allow"`. A `deny` value, or an `ask` call you rejected or have not answered yet, must not run. Neither of the two permitted cases overrides closure: a call that closed before you ran it, such as after an interrupt, is skipped as well.